Multi Round-Trip Requests (MRTR) is the pattern that elicitation follows in Model Context Protocol (MCP) version 2026-07-28. Elicitation lets a server ask the user for information. Under MRTR, a server that needs user input while processing a request such as `tools/call` responds with an `InputRequiredResult`, whose `inputRequests` field holds one or more `elicitation/create` requests. A shortened result:

```json
{
  "resultType": "input_required",
  "inputRequests": {
    "bookingConfirmation": {
      "method": "elicitation/create",
      "params": {
        "mode": "form",
        "message": "Please confirm your Barcelona vacation booking: flights June 15-22, beachfront hotel, total $3,000.",
        "requestedSchema": {
          "type": "object",
          "properties": {
            "confirmBooking": { "type": "boolean" }
          },
          "required": ["confirmBooking"]
        }
      }
    }
  }
}
```